When Claude shows an error saying that output was blocked under a content filtering policy, a user on the Free, Pro or Max plan can look up the reason for it. The explanation is kept among the Consumers articles of the Anthropic Privacy Center. The exact wording to look for is "Output blocked by content filtering policy."